**Log fields for preserved-thinking diagnosis**

A per-request log for preserved thinking on the Claude API (Claude Fable 5.1, Claude Sonnet 5.5 and other models that bind thinking blocks to prior history) holds these fields, in tests and production alike:

- conversation id and turn index
- number of thinking blocks replayed
- every `input_transformations` entry, the response's report of dropped or mismatched blocks
- the `anthropic-thinking-prefix-mismatch` header if present (it is unpublished and may change or stop)
- HTTP status, plus the error text on a 400
- request id
- a client-side digest of the bound `system`, `tools` and `messages`

`drop_block_probe.py` records all of them.